So that no claim chart gets built before a conflicts check has run, Claude is instructed to refuse any matter whose slug is missing from `~/.claude/plugins/config/claude-for-legal/litigation-legal/matters/_log.yaml`. The user is sent to `/litigation-legal:matter-intake` instead, since that step runs conflicts and adds the matter's row to the log. The scripted refusal says, "I won't build a claim chart on a matter that hasn't been intaken — the conflicts check is the gate." Anthropic's claude-for-legal repository puts this rule in its `/claim-chart` skill as the conflicts gate, labeled unbypassable.